Ordinary turns succeed for a Go agent that reconciles a ferry company's timetables, but each attempt to condense its history fails with a 400. The agent runs on the Anthropic SDK tool runner with a task budget, and its code fills in how much of the budget is left.

That field is the cause. When `CompactBeforeNextTurn()` triggers on-demand compaction (beta `compact-2026-09-04`, which replaces the history with a summary block), the runner builds the request from its own parameters and sends the task budget unchanged. With `remaining` set, the compaction request returns a 400 error. A runner that compacts on demand can have a task budget, but it should leave this field unset:

- Go and C#: `OutputConfig.TaskBudget.Remaining`
- Java and PHP: `outputConfig.taskBudget.remaining`
- Other SDK languages: `output_config.task_budget.remaining`